**If I drive preserved-thinking fixes through `hillclimb`, what's the metric and what does a round look like?**

The metric is the drop count, and you need an eval in the project first. Preserved thinking is the Claude API check, on models such as Opus 5.5 and Claude Haiku 5.5, that invalidates `thinking` blocks after earlier content is edited. With an eval in place, the fixing stage of `preserved-thinking-migration` runs as a hill-climb using the `/claude-api` `hillclimb` subcommand's loop. Each round makes one change, measures it, and then keeps or reverts it. For example, one round might stop stripping a per-turn reminder, and the measured drop count decides whether that change stays.